A 90% cut in app development time, for users building AI-powered platforms, is a result reported in one of Anthropic's customer case studies. The study credits the reduction to a no-code service working with Claude, where applications are described in natural language by people who need no coding experience. That service is ChatAndBuild.